Editing a tool definition between Claude API requests, for example rewording a tool's `description`, wipes out the full prompt cache, covering tools, system and messages alike. The reason is ordering. Invalidation starts at the changed level and extends to all later ones, and tools come first. This order is the cache's prefix hierarchy: `tools`, then `system`, then `messages`.